While Claude refactors a large codebase, Beatriz answers email and keeps glancing back to see whether it has finished. She wants an alert when the main conversation's turn ends, but not when she stopped it herself.

A Claude Code mod can hook `turn.complete` and call `$.ui.notify`, which sends a notification from her terminal:

```javascript
on('turn.complete', ($, e, next) => {
  const isMainTurn = e.agentId === undefined && !e.isAborted
  const fallBack = () => $.ui.toast('Turn finished')
  if (isMainTurn) {
    $.ui.notify('Turn finished').then(sent => {
      const hasText = sent.isSent && sent.channel !== 'terminal_bell'
      if (!hasText) fallBack()
    }, fallBack)
  }
  return next(e)
})
```

The `isMainTurn` check selects the main conversation's turns that ended without an interruption. A toast, a brief message inside Claude Code, appears when no notification with text went out: nothing was sent, the call rejected, or the `terminal_bell` channel only rang the bell. The hook returns `next(e)` without waiting for the notification, because the user's `Notification` hooks run first and can take a while.